**How the security-guidance plugin delivers end-of-turn findings**

The security-guidance plugin for Claude Code runs its end-of-turn review, a model review of the git diff from one round of Claude working and replying, in the background. Claude's reply therefore arrives without waiting for the review to finish. When the review finds issues, the plugin re-prompts Claude with the findings, and Claude addresses them as a follow-up. Both the finding and Claude's resolution appear directly in your session. The review only operates when the working directory is a git repository.